Unblocked is a plugin in the Claude marketplace, where its page is at claude.com/marketplace/plugins/unblocked. The tagline on that page reads "Bring full context to every agent and AI tools." The listing goes on to describe Unblocked as "the context layer for agentic software development," meaning software development in which AI agents carry out the work. The context in question comes from a team's code, conversations, issues, docs, product and production systems.